**Q: Our MCP extension is still changing a lot, and I'd hate for people to build on it thinking it's settled. Is there an accepted way to warn them?**

There is. SEP-2133 (created 2025-01-21) says that Model Context Protocol extensions, the optional additions to the core specification, SHOULD document their approach to backwards compatibility and stability. As one example of doing so, an extension MAY advertise itself as "experimental", which tells implementers that it may break without notice. Documenting the approach is a recommendation (SHOULD), and the "experimental" label is one permitted option (MAY), so a more stable extension would describe its own approach instead.

SEP-2133 has Final status and is kept as the accepted design. Later changes are found in the current MCP specification and changelog.